**What replaces `apiKeyHelper` in the Enterprise Admin Console**

An admin whose `managed-settings.json` sets `apiKeyHelper` for Claude Code has two things to handle when moving to the Enterprise Admin Console. The program must be installed on every developer's computer, since that remains the organization's job. The value entered in the console must be a path to that program rather than a shell command. The field that accepts the path is the **Helper script**, found on the **Connection** page.